**Q: Sponsor duties per Anthropic's clinical-trial-protocol skill?**

Section 10.5, "Key Roles and Study Governance," gives the sponsor overall oversight of the study. The skill's guidance, in the anthropics/healthcare GitHub repository, also assigns the sponsor these duties:

- Regulatory submissions: the IND for drugs or IDE for devices, safety and annual reports, and amendments
- Funding
- Monitoring and quality assurance (QA)
- Data management, covering the electronic case report form (eCRF) and the database
- Safety reporting
- Study supplies and site support
- Closeout, which includes the final report, results posting and archiving